# The sample server's three stages: run it, test it, replace it

`hello-mcp` is the stand-in MCP server in the Docker Compose quickstart for MCP tunnels on Claude Platform (research preview). It lets you verify a tunnel before your own server is involved.

## Running

The service's base image is `python:3.13-slim`, the working directory is `/app`, and the Python file `hello_server.py` is mounted there read-only. At container start one command installs the dependency and launches the script:

```yaml
command: sh -c "pip install --quiet mcp && python hello_server.py"
```

The script offers a single tool, `hello`, on port 9000.

## Testing

The test takes place on the Sessions page of the Claude Console, `platform.claude.com/sessions`. After clicking **Create session**, you choose **Create new agent** from the **Agent** dropdown and give the agent a name. The prefilled model stays unchanged. The tunnel is added under **MCP servers**, with **Subdomain** `echo` and **Path** `mcp`, and an environment has to be selected. The Console may warn at this point that the selected environment blocks MCP servers. Once the session exists, you ask the agent to use the `hello` tool.

## Replacing

Your own server takes over in three moves:

1. Add it to `docker-compose.yaml` as a service. Running it on the same Docker network is the alternative.
2. Create an entry for it under `routes` in `config/mcp-proxy.yaml`, in the same shape as `echo: http://hello-mcp:9000`.
3. Restart the proxy container once the route is saved:

```bash
docker compose restart mcp-proxy
```